Everything a board-game publisher's Claude agent needs is already in the rulebook drafts it is given. Its job is to find contradictions between chapters, and the Rust developer sees no reason for it to look anything up online.

The agent toolset in Claude Managed Agents (beta) includes two web tools, web fetch and web search, and they should be on only when the job needs the web. In the Rust SDK (the `anthropic` crate), each tool is turned off with its own `.add_config(...)` call:

```rust
use anthropic::types::beta::agents::{
    BetaManagedAgentsAgentToolset20260401Params,
    BetaManagedAgentsWebFetchToolConfigParams,
    BetaManagedAgentsWebSearchToolConfigParams,
};

let toolset = BetaManagedAgentsAgentToolset20260401Params::new()
    .add_config(BetaManagedAgentsWebFetchToolConfigParams::new().enabled(false))
    .add_config(BetaManagedAgentsWebSearchToolConfigParams::new().enabled(false));
```

Each configuration applies to a single tool, so both lines are needed to have both web tools off. The toolset is then attached with `.add_tool(toolset)`, chained after `.build()` on `AgentCreateParams::builder()`.